**Which skills for React Native Meeting Embed, and in what order?**

Two skills, chained. In the partner-built Zoom plugin for Claude (anthropics/knowledge-work-plugins), the React Native Meeting Embed use case begins with `meeting-sdk/react-native`, which covers the React Native wrapper's APIs and platform setup. Second comes `zoom-oauth`, which covers backend token handling for two tokens: the SDK JWT, which the backend issues for the mobile client, and the ZAK, which a host uses when starting a meeting. The split follows the architecture: the first skill concerns the mobile app's side of the Zoom Meeting SDK, and the second concerns the tokens handled on the backend.